**Marketplace rules that claude.ai checks too**

Dana administers Claude for a consultancy and wants one set of plugin catalog rules to cover both Claude Code and staff adding catalogs on the web. She sets the `strictKnownMarketplaces` allowlist and `blockedMarketplaces` blocklist in the claude.ai admin console. Claude Code enforces them in sessions that read server-managed settings.

claude.ai also checks them when anyone in the organization adds a marketplace from a git repository on claude.ai, or from the Desktop app's **Customize** or **Plugins** page outside the Code tab. This covers a marketplace added for one member's account and one added for the whole organization. A repository the allowlist doesn't allow, or the blocklist names, is refused.

Two gaps remain: claude.ai doesn't re-check marketplaces added before Dana set the lists, and it doesn't check uploaded plugins.